The trigger for compaction, the Claude API beta that summarizes earlier conversation context on the server, is counted in input tokens. Its default value is 150K. A developer who has enabled compaction makes no separate call to start a summary: when a request's input reaches the trigger, the summarization happens automatically. The response then contains a `compaction` block that has to be sent back on later requests. This applies to the models that support the feature, which are Fable / Mythos 5/5.1/5.2, Opus 4.6+ and Sonnet 4.6+.